Whenever an event about the weekly training-plan job reaches a running-coach app's server, the handler lists all the job's past attempts and assumes that the newest one is the subject. Two attempts close together make it pick the wrong one.

The guess is unnecessary in Claude Managed Agents (beta). The job is a scheduled deployment, and every trigger attempt is stored as a `deployment_run` record with a `drun_` ID. A `deployment_run.*` webhook event names its run in `data.deployment_run_id`. The handler reads that value and passes it to GetDeploymentRun:

```
GET /v1/deployment_runs/{deployment_run_id}
anthropic-beta: managed-agents-2026-04-01
```

The response is that single record, holding either the created `session_id` or an `error.type`. In the Python SDK the method is `client.beta.deployment_runs.retrieve`, and in TypeScript the resource is spelled `deploymentRuns`.